The Figma and Miro connectors each play a distinct part in a competitive heuristic audit in Claude Cowork, where Claude scores competitor screens against usability heuristics. With Figma connected, Claude can compare competitor screens side by side with the team's own current frames. With Miro connected, Claude can drop the scored teardown onto a board for the competitive workshop. The user adds each connector and controls its permissions and access.